"Request tunnel access" is the first ticket in the backlog for a recipe app's new meal-planning chat. The teammate who filed it had heard that Claude needs a special path to Model Context Protocol (MCP) servers. The app's ingredient-lookup MCP server, however, is already deployed on a public host and answers requests from the internet.

The ticket can be closed. MCP tunnels, which are in research preview on Claude Platform and available in Claude Enterprise, give Claude a path to servers inside a private network. They fit a server that can't have a public endpoint, or a network that can't allow inbound traffic from Anthropic's IP addresses. When a server is already reachable from the internet, connect to it directly.

Because the meal-planning chat calls the Messages API, the direct option for this team is the Messages API MCP connector.